Three different situations in a Zoom OAuth integration share one error code. A missing token produces "Token cannot be empty." and is resolved by confirming that the header contains the token with the right value. An unexpected failure produces an exception message, a catch-all case in which the code gets reported to Zoom. Sometimes no message arrives at all; the cause then depends on the API, and the path forward is looking up the tracking ID in the logs and contacting Zoom. The Zoom plugin's `oauth-errors.md` file lists all three under error 4700.